**Q: I'm a first-year grad student and "let a parameter float" sounds abstract to me. Does the Bio-Research plugin's problem inversion reference show a real case?**

It gives a lecture example. In the Problem Inversion Strategies reference, part of the scientific-problem-selection skill in Anthropic's Bio-Research plugin, a project is stuck on spatial transcriptomics of APC-T cell interactions in the tumor microenvironment. Three things had all been held fixed: the technique, the cell types and the context. The Unfix Parameters strategy releases each one and asks a new question. Freeing the technique prompts "What else could measure these interactions?" Freeing the cell types prompts "What other interactions matter in tumors?" Freeing the context prompts "Where else do APC-T interactions matter?"